**Someone mentioned a system prompt that Claude gets when tools are on. I never wrote one, so is it real, and is it free?**

It is real, and it is billed. Whenever a Claude API request uses the `tools` parameter, the API automatically includes a special system prompt that enables tool use. You don't have to supply it.

Its size depends on two things: the model, and the `tool_choice` setting, which governs whether Claude decides for itself to call a tool (the default, `{"type": "auto"}`) or is required to call one. On Claude Opus 5, for instance, it is 286 tokens with `auto` or `none` and 406 tokens with `any` or `tool`. Those tokens are added to your normal input and output tokens to calculate the total cost of the request.